A freelance translator named Tobias wants to delegate a multi-step errand that crosses several websites. His question is practical: what happens halfway through, when one of those sites asks for a username and password? He pictures the job simply ending at the sign-in page.

With the 1Password connector from the Claude marketplace, Claude Duet has a way past that point. When a task reaches a site that needs a login, Claude Duet can request one from 1Password and keep going with the task. Tobias sees the request in 1Password and chooses which login to allow, or denies it.

He should not assume this works everywhere. The connector's listing states, "Some sites aren't supported." A task that depends on one of those sites can't rely on the connector for signing in.